A manuscript editor for Mac tells writers to shorten their selection when a chapter is too big to send. The developer shows that message on `LanguageModelError.contextSizeExceeded`, but a very long chapter slipped past it into the generic error alert.

Claude for Foundation Models, the beta Swift package for Apple's Foundation Models framework on the OS 27 betas, raises `.contextSizeExceeded` in two situations. One is a request over the Claude API's size limit (HTTP 413). The other is an invalid request whose error message contains the word `context`. The usual error for an overly long prompt takes a different path: it reaches the app as an API error type that the package doesn't make public.

So the editor must also handle long input in a general `catch`, where `localizedDescription` carries the API's message:

```swift
do {
  let response = try await session.respond(to: prompt)
  print(response.content)
} catch {
  print(error.localizedDescription)
}
```